**Bad credential or bad workflow?**

An authentication failure in a GitHub workflow that runs Claude raises the question of whether the credential or the workflow is at fault. The recommended order is to rule out the credential first. Try the same API key or OAuth token locally by running `claude`, the command that starts Claude Code in a shell, and see whether it is accepted. Doing this before you inspect the workflow file is the standard approach to authentication errors in the Claude Code GitHub Action.